**Drawing a timeline of inference, grading and compaction**

To plot what a Claude Managed Agents session was doing over time, a developer can draw a bar for each model inference, opening it at `span.model_request_start` and closing it at `span.model_request_end`. Sessions with a rubric-graded outcome add grader activity, reported in three stages by `span.outcome_evaluation_start`, `_ongoing` and `_end`. A filter on the `span.` prefix would miss one marker worth plotting, because the moment the context is compacted comes under a different prefix as `agent.thread_context_compacted`.